`client.beta.environments.create(...)` is the Python call that creates an environment in Claude Managed Agents (beta), set up with the networking your agent needs. Like the agent, the environment is created once and reused across sessions. Every session refers to the pair through `agent` and `environment_id`. The example uses a cloud environment with limited networking that allows package managers:

```python
environment = client.beta.environments.create(
    name="weather-env",
    config={
        "type": "cloud",
        "networking": {"type": "limited", "allow_package_managers": True},
    },
)

session = client.beta.sessions.create(
    agent={"type": "agent", "id": agent.id, "version": agent.version},
    environment_id=environment.id,
)
```